**Hot reloading question for mods Claude writes in Claude Code**

The hot reloading question is what Claude Code asks when Claude writes a mod in an interactive session: whether to enable hot reloading. If the question ends three times without an answer picked, hot reloading stays off, the mod doesn't load, and Claude Code doesn't ask again. One way it ends like that is when you've set `askUserQuestionTimeout` and the time passes, a setting that applies because the question uses the same dialog as `AskUserQuestion`. Dismissing the question yourself doesn't count toward the three.